Lena maintains a procurement agent that reads a long vendor price history once, weighs it, and never needs it again. She knows the Claude API can prune stale content in two ways and isn't sure which one to switch on.

The choice follows from what is bloating the context. Context editing, a beta feature, offers `clear_tool_uses`, which removes older tool results and leaves a short placeholder, and `clear_thinking`, which removes thinking blocks from prior turns. Lena's problem is a large tool result that is no longer needed, so tool clearing is the right edit; `clear_thinking` would leave the price history in place. In the Python SDK she passes `betas=["context-management-2025-06-27"]` and adds an edit of type `clear_tool_uses_20250919` with a token trigger to `context_management`. Because each clear invalidates the prompt cache from the edited point forward, she keeps that trigger high.